# Worked example: overriding and restoring a guest policy in Claude Tag

An admin at an organization on a Claude Enterprise plan uses the beta Claude Tag API to manage a Slack channel that is already set up. Its `slch_` ID is stored in `CHANNEL_ID`. A Slack guest is joining for a project, so the admin looks at `guest_policy`, the setting for what Claude does while a guest is in the channel and in channels shared with another company.

**Step 1: see what applies now.** The workspace and the **Slack** page in Claude Tag settings also supply values to a channel. The admin therefore sends a GET request to `/v1/organizations/claude_tag/slack_channels/$CHANNEL_ID?include_inherited=true`, reads the values in effect from `settings`, and learns where each came from in `sources`.

**Step 2: override one value.** The choices are `{"type": "restrict"}`, `{"type": "channel_only"}`, and `{"type": "allow"}`, though some values aren't available in every channel or organization. An update contains only what is changing:

```bash
curl -X POST \
  "https://api.anthropic.com/v1/organizations/claude_tag/slack_channels/$CHANNEL_ID" \
  -H "content-type: application/json" \
  -H "x-api-key: $ANTHROPIC_API_KEY" \
  -H "anthropic-version: 2026-10-21" \
  -H "anthropic-beta: experimental-claude-tag-2026-10-21" \
  -d '{"settings": {"guest_policy": {"type": "channel_only"}}}'
```

**Step 3: restore the inherited value.** After the project, the same endpoint receives `{"settings": {"guest_policy": null}}`, and the channel goes back to the value from the workspace or the **Slack** page. This use of `null` works for every setting except `reply_mode`, which can't be cleared.

**Step 4: switch Claude off.** With the channel no longer in use, the admin posts `{"settings": {"enabled": false}}`. Had the channel been shared across Enterprise Grid workspaces, keeping Claude out would have required other controls.